**Need an audit of every dream we've ever run in Claude Managed Agents, archived ones too. Page size? Sort order? Python.**

Call `client.beta.dreams.list()`. It covers the dreams (research preview memory-curation jobs) in your workspace, newest first. Archived dreams are left out unless you set `include_archived` to `true`. Page size is set by `limit`, which defaults to 20 and has a maximum of 100, and the `page` cursor moves through the results.

```python
for listed_dream in client.beta.dreams.list(limit=100, include_archived=True):
    print(listed_dream.id, listed_dream.status)
```

Without `include_archived`, as in `client.beta.dreams.list(limit=20)`, you get only the non-archived dreams. In Java and PHP the option is named `includeArchived`, and in C# and Go it is `IncludeArchived`.